# How tool configuration moved in the MCP connector

The MCP connector is a beta feature of the Claude API that lets a Messages API request reach remote Model Context Protocol (MCP) servers without a separate MCP client. Its request shape has changed since the `mcp-client-2025-04-04` version, which is now deprecated.

In that older version, each entry in `mcp_servers` carried its own tool settings. A `tool_configuration` object held two properties: `enabled`, a boolean, and `allowed_tools`, an array of tool names.

```json
{
  "mcp_servers": [
    {
      "type": "url",
      "url": "https://example-server.modelcontextprotocol.io/sse",
      "name": "example-mcp",
      "authorization_token": "YOUR_TOKEN",
      "tool_configuration": {
        "enabled": true,
        "allowed_tools": ["example_tool_1", "example_tool_2"]
      }
    }
  ]
}
```

The migration target is `mcp-client-2025-11-20`. There, an MCPToolset takes over the job of `tool_configuration`. An MCPToolset is an object in the request's `tools` array with `"type": "mcp_toolset"`, and its `mcp_server_name` repeats the `name` of the server it configures. The server entry keeps only `type: "url"`, `url`, `name` and `authorization_token`.

Three old configurations have direct equivalents. A server that had no `tool_configuration` at all exposed every tool, and it maps to an MCPToolset that has neither `default_config` nor `configs`. The old `tool_configuration.enabled` flag corresponds to `default_config.enabled`, so a server set to `enabled: false` gets a toolset with `default_config.enabled: false`. An `allowed_tools` list becomes an allowlist in two parts: `default_config.enabled: false` switches everything off, and each wanted tool is switched on by name in `configs`.